**A teammate has access, but this login seems not to**

Tomás is adding an assistant to a bike-share maintenance app, and he wants the agents to run on a server that his company operates. A coworker says the company was already approved for this, yet Tomás sees no sign of it under his login.

The product he wants is self-hosted Claude Managed Agents, and it isn't open by default. A developer who belongs to a Claude Console organization that already has access should sign in to the Claude Console at platform.claude.com and switch to that organization. Tomás belongs to two organizations, so switching to the approved one is his first step.

If none of his organizations has access, the way to get it is to contact the company's Anthropic account team and request access to self-hosted Claude Managed Agents.